Two situations stop a self-service attempt to link a cloud account or project for Claude user profiles. Either a different organization already holds a link to that AWS account or Google Cloud project, or you have reached the number of links allowed. Both limits come from the Verification Portal, where accounts for Amazon Bedrock and projects for Claude Models on Google Cloud (Google managed) can be linked to the organization that creates your user profiles. Getting past either one means contacting your Anthropic account team.